A publishing house applied at the request of the vendor behind its Claude-based manuscript formatting tool. The page now reads **You're approved** with a **Set up organizations** button, and the developer assumes that everything he applied for is available.

This status is narrower. On an Enterprise Frontier Safeguards (EFS, in beta) application in Anthropic's Verification Portal, **You're approved** paired with **Set up organizations** means that the EFS terms aren't open to the company. To pursue EFS, he clicks **Contact support**.

The other benefit of approval may still be within reach. The data retention exemption lets Covered Models, the models that require data retention, run under the vendor's Legacy zero data retention (Legacy ZDR). Where Legacy ZDR applies, the publisher can still get that exemption. It depends on the vendor having Legacy ZDR and having completed its own steps with Anthropic.